After twenty lever designs have been generated, a product manager asks which one the team should build. The design-space-explore skill in Anthropic's Claude for Manufacturing plugin doesn't answer that, because it does not run analysis or decide anything about the trade study. What it delivers is a handoff package with two parts. One is the variant manifest, which lists each Autodesk Fusion variant with its parameters, properties and status. The other is the generation report, covering what succeeded, what failed to regenerate and why, and what was skipped and why. An analysis tool or a person evaluates the variants and returns results into that package, and the `trade-study-report` skill then consumes it. From that point, `trade-study-report` and the engineer own what happens next, including the manager's question.